The business-pulse skill in Anthropic's small-business plugin tells Claude how to handle a Gmail auth error while building the pulse, its business briefing. Claude is to carry on without the Watch List section, record the problem in the appendix, and leave everything else untouched:

```
Claude: [Gmail auth error]
        → continues pulse without Watch List section
        → appendix: "Gmail — auth error; Watch List unavailable this run"
        → all other sections unaffected
```

The pulse still delivers value, and the owner is "informed, not alarmed."